**Linked personal accounts: ending the link to Claude**

A linked personal account is a member's own GitHub account connected to a Claude organization through the Claude GitHub App. The standard way to end the link is for the account's owner to uninstall the app from it. On Team and Enterprise plans, an Owner of the Claude organization gains a direct route once the organization limits which accounts can be linked: linked personal accounts become visible on the Git providers page, where the Owner can unlink them.